Nikhil Zhou teaches evening coding classes in a mid-sized town and keeps meeting people who use Claude but have nowhere local to gather. He would organize something himself if he did not have to do it alone. The role that fits is Claude Community Ambassador. An Ambassador builds and leads the Claude Community in their own city, and does so with support from Anthropic. Ambassadors are also the people who host Claude Community Events, the gatherings held around the world where attendees meet others building with Claude. The Claude Community page invites people to become an Ambassador under the heading "Build and lead the community you want to see."